**Which Go option handles a given Claude tracing need?**

Go developers adjusting the Anthropic SDK's OpenTelemetry output can go from the need to the function. To move off the `metadata_only` default and capture prompts and responses, use `option.WithOpenTelemetryTracesContentMode()`. The 0.75 MB content limit per span changes through `option.WithOpenTelemetryTracesMaxContentBytes()`. Related calls are tied together by `option.WithOpenTelemetryConversationID()`, whose always-exported value should contain no secrets or personal data. A specific tracer provider, the object that creates spans, is selected by `option.WithTracerProvider()`. Trace context and baggage headers are governed by `option.WithOpenTelemetryPropagation()`. A client that should emit no spans takes `option.WithoutOpenTelemetry()`.